**Section 4.1(b) of the Linked Billing Beta Terms**

Section 4.1(b) of the Linked Billing Beta Terms is required reading before you run an agent in a sandbox with a customer's OAuth access token, the credential that bills only that customer for Claude requests. The terms are published at https://www.anthropic.com/legal/linked-billing-terms. Questions about 4.1(b) go to your Anthropic account team. Linked billing belongs to Claude Platform OAuth, which is a Beta Service.